**Q: No pin icon on my Claude pane. Is something broken?**

Possibly not; it depends on where you are using Claude for Outlook. Microsoft says the pane can be pinned, so it stays open between emails, in Outlook on the web, in both new and classic Outlook on Windows, and in Outlook on Mac. Pinning is not offered in Outlook.com, and it is not offered for appointments and meetings. If you have no pin, remain on the same email or calendar event until Claude has finished, because moving away from an unpinned pane can make Outlook close or reload it and stop Claude.